A note meant for a single turn, a tool that becomes relevant late, an instruction revised after the tenth exchange: each tempts a Claude API harness to rewrite `system` or `tools` and forfeit the prompt cache. Appending avoids that. The temporary note becomes a turn-scoped reminder using `clear_at`. The tool change is expressed with a `tool_addition` or `tool_removal` block. The revised instruction goes into `messages` as a `role: "system"` message. These append-only forms keep the prefix intact, on the models that support each one.